`requestMediaPermissions` is the function that the Zoom plugin's Web SDK Embedding guide for Claude uses to request camera and microphone permissions before joining a meeting. It awaits `getUserMedia` with video and audio inside a try/catch, returning true on success. If permission is denied, it logs the error and returns false.

```javascript
async function requestMediaPermissions() {
  try {
    await navigator.mediaDevices.getUserMedia({ 
      video: true, 
      audio: true 
    });
    return true;
  } catch (err) {
    console.error('Permission denied:', err);
    return false;
  }
}
```